**Q: First day with the Claude Tag API, so forgive the basic question. How do I see how much rate limit is left? My test call showed nothing.**

Look for three response headers: `anthropic-ratelimit-requests-limit`, `anthropic-ratelimit-requests-remaining`, and `anthropic-ratelimit-requests-reset`. They describe the budget that your request was checked against, which is the read budget for a `GET` and the change budget for a `POST` or `DELETE`.

They appear whatever the status is, success or error, provided the API got as far as that budget check. A request turned away earlier carries none of them, and a wrong key, scope, or headers is one such case. So check your setup: the API is in beta for Claude Enterprise organizations only, a `GET` needs the `read:claude_tag` scope, and cURL calls need `anthropic-beta: experimental-claude-tag-2026-10-21`.